**Review comments on a test plan for Sign in with Claude**

The plan under review covers a new OAuth app for Sign in with Claude, a Beta Service that lets people sign in to a product with their Claude account. The app is still in testing, so only the people on its **Test users** list in the Claude Console can sign in.

> *Invite all 14 QA engineers as test users.*

The list stops at 10 people. Pick the first group, and swap addresses when the second group's turn comes.

> *Enter Dana as `dana+qa@example.com` so that she stands out in the list.*

Dana's Claude account is `dana@example.com`, and the entry has to be that address. A plus suffix makes it a different address, so `dana+qa@example.com` wouldn't let her in. Capitalization is ignored, which means `Dana@Example.com` would match.

> *Negative case: an unlisted person tries to sign in. Expected result: to be determined.*

There are two results to fill in. The person sees a message saying that the app is in testing. If they then return to our app, it receives `access_denied`. Check both, and remember that the error arrives only when the person comes back.

> *Delete a tester's address, then assert that their tokens fail immediately.*

This assertion isn't safe. Tokens that our app holds for a removed tester might go on working until they expire. To confirm the removal, have that person start a fresh sign-in and look for the testing message.